`middle_click` belongs to the `computer` toolset in the Claude Messages API and clicks the middle mouse button. Its input type, `ComputerMiddleClickInput`, lets the click go to a specified (x, y) pixel coordinate. If `coordinate` is omitted, the middle button is clicked at the current cursor position. Calls to the tool are described by a `ComputerMiddleClickToolUseBlock`, whose fields include the following:

```
input: ComputerMiddleClickInput
name: "middle_click"
toolset_name: "computer"
```